**Five questions to ask before connecting self-hosted Claude Managed Agents to an existing gateway**

A model gateway is a service that you run to receive model calls from a self-hosted Claude Managed Agents server. Its owners' answers to these questions decide your settings.

**1. Which request format does it accept?** For Amazon Bedrock's InvokeModel format, set `inference.provider` to `gateway` and `inference.gateway.format` to `bedrock-invoke`. For the `rawPredict` format of Claude Models on Google Cloud (Google managed), use `gateway` with `vertex-raw-predict`. If it accepts the same requests as the Claude API, two connection methods remain, and questions 2 and 3 separate them.

**2. How does it authenticate callers?** One long-lived credential lets you keep the default `anthropic` provider and set `ANTHROPIC_BASE_URL` to the gateway's address. Tokens that are short-lived, or a credential carried in another header, mean `gateway` with the `anthropic-messages` format.

**3. Does it have its own model IDs?** A yes also leads to `gateway` with `anthropic-messages`, even when the credential is long-lived.

**4. Does it relay streamed replies as they arrive?** It has to, because long replies can fail otherwise. Have this configured before you restart your servers.

**5. In Claude API requests, does it forward the whole `anthropic-beta` header and the `thinking.block_binding` request field?** Those two items let models keep their earlier thinking. With `format: anthropic-messages` the order of work matters: confirm that both are forwarded, or turns can fail, and only then turn on the setting.

```yaml
inference:
  thinking_binding: true
```